# Code review: four grader files for a release-notes plugin

These comments cover graders in a Claude Code plugin eval case, run with `claude plugin eval`. A grader is a pass/fail check on the run, stored as a file under `graders/`.

**`graders/mentions-breaking.md`**

```markdown
---
type: regex
pattern: "(?i)breaking change"
---
```

The pattern is a JavaScript regex, and inline `(?i)` isn't supported. Change it to `pattern: "breaking change"` and add `flags: i`. If the phrase should appear exactly once, add `match: "count:1"`. To forbid it instead, use `match: not_contains`.

**`graders/no-subagent.md`**

```markdown
---
type: tool_used
tool: Agent
max: 0
---
```

The goal is to assert that `Agent` was never called, but `min` still has its default of 1. Set both `min: 0` and `max: 0`. The grader passes when the number of matching calls falls between the two bounds, and `max` is unlimited when omitted. An optional `input_match` regex would narrow the count to calls whose JSON-encoded input matches.

**`graders/notes-written.md`**

```markdown
---
type: file_exists
path: "notes/*.md"
---
```

This one is correct as long as Claude creates the notes file. A `file_exists` grader counts only files created during the run, so a pre-existing file that Claude edits won't satisfy the glob. Adding `exists: false` would flip the check to require no match.

**`graders/tone.md`**

```markdown
---
type: llm
focus: last_message
---
```

The body is empty, and in the `.md` layout the body is the criteria. Write the rubric below the frontmatter, for example "The reply groups changes by feature." The grader passes when the judge model votes PASS in at least two of three votes.